**Finding the ID of a newly created CMEK external key config**

Creating a CMEK external key config leaves a record in the Claude Compliance API activity feed, and that record identifies the new config by its tagged ID. The ID is in the string field `external_key_id`, which is not optional. The object carrying it is `OrgExternalKeyCreated`, and the activity type to look for is `org_external_key_created`. Passing that type to the `activity_types[]` query parameter limits the results to these creations:

```
GET /v1/compliance/activities?activity_types[]=org_external_key_created
```